The founder of a design agency keeps getting the same request from staff: let us use plugins in Claude. He holds the owner role on the agency's Team plan, which is the role needed to enable them on Team and Enterprise plans.

1. Go to Organization settings > Library > Policy.
2. Turn on Cloud code execution and file creation if it's off, since plugins require it.
3. Turn on Skills. From November 30, 2026, this setting is named Plugins.

Doing this before November 30 keeps plugins working in the Claude Desktop app, where they're otherwise blocked from that date. A warning applies to any organization that uses the HIPAA configuration: its BAA doesn't cover connectors, plugins, or skills even once an owner turns them on, so protected health information (PHI) must stay out of them.